**Naming a Claude Code session's billing group on a Claude apps gateway**

Organizations whose Claude apps gateway sets `admin.billing_group_tag` can have a Claude Code session state which billing group it falls under. Claude Code added this ability in version 2.1.327 on November 17, 2026, for gateways with that option set. On the Claude Code side, the billing group's name goes in a setting called `attributionProject`.